A developer named Tomasz is wondering whether Claude can handle a signup flow that spans a web form, a second browser tab and a separate application. Each step depends on what appears on screen after the previous one, and he is tired of walking through it by hand.

Computer use, the feature that lets Claude control a desktop environment as a person would, covers these actions. With it, Claude can:

- take screenshots to see what is on screen
- click buttons and links
- type text into forms and applications
- navigate between different applications and browser tabs
- follow multi-step processes that require visual feedback

The last ability matters most for Tomasz, because his flow requires looking at the screen before acting. He describes the flow to Claude in small steps and runs the session in an isolated environment, away from his main system.